**Comparison: investigating and building with the Fingerprint connector for Claude**

Fingerprint's connector in the Claude marketplace, the Fingerprint MCP Server, serves two kinds of request. One is investigating a site's traffic for fraud, and the other is integrating Fingerprint into an application.

**Investigation.** This use draws on device intelligence, meaning the signals that Fingerprint captures on a site's highest-risk pages and actions, such as login, checkout and account creation. Among those signals are bot detection, VPN usage, browser tampering and visitor behavior. Three of the prompts that Fingerprint's listing suggests fit this use. Someone checking recent automated activity might write, "Show me bot traffic from the last hour." A person who notices a jump in new accounts could ask, "Is this signup spike part of a coordinated operation?" For a view of individual visitors, the suggested wording is "Who are my most suspicious visitors and why?"

**Integration.** Developers can use the same connector to build and integrate Fingerprint into their applications. The guidance covers setup, configuration and best practices, and it arrives without the developer leaving the conversation. The matching suggested prompt is "Help me implement Fingerprint to protect my site."

**One tool set.** The connector offers a single list of ten tools. Two carry events in their names: `search_events` and `get_event`. Seven are named for API keys or environments: `create_api_key`, `get_api_key`, `list_api_keys`, `update_api_key`, `create_environment`, `list_environments` and `update_environment`. The remaining tool is `get_current_time`.